`budget_reached` is not always the session-level `stop_reason` when a Claude Managed Agents thread is paused at the spending cap. If a second thread is waiting on a tool ask, such as a call needing `user.tool_confirmation` or `user.custom_tool_result`, the session reports `requires_action` instead. The client should respond to the ask in the normal way. Settling it triggers no model request, and model requests are what the budget check guards.